**Q: I half remember that an openpyxl chart with a date axis needs one extra line, or Excel may complain about the file. Is that a real thing?**

Yes, it is real. Anthropic's xlsx skill, which guides Claude through creating and editing spreadsheets, includes it in its list of openpyxl gotchas. When a chart uses a `DateAxis`, the `crossAx` property of its y-axis needs to be set to `500`:

```python
chart.y_axis.crossAx = 500
```

The skill's warning is that Excel may offer to repair the file if a `DateAxis` chart is saved without that line.